**How could requests be retained outside a platform's bucket?**

A company that serves Claude to its own customers from Google Cloud uses Enterprise Frontier Safeguards (EFS, beta) so that retained prompts and responses sit in its own bucket. That arrangement has a gap if a linked project still has Google's data retention or Google's data sharing turned on for Claude models: Anthropic can then retain the project's requests elsewhere. One setting left on is enough. Before enrolling, go through all linked projects and confirm that both are off. If you use the Cyber Verification Program, consult your account team before you make a change.